A job-quoting app for electrical contractors has started building its own review form to decide which client firms get their Claude API traffic handled without data retention. Then Anthropic tells the vendor that its customers apply to Anthropic directly.

That makes the in-house form the wrong tool. Claude Platform has an application path for this case, in which the vendor's customers, called end customers, apply for zero data retention (ZDR) on Covered Models. The vendor sends each one an enrollment link, and the end customer applies from it in the Verification Portal at portal.anthropic.com. Anthropic reviews every application, which can take several weeks, so the vendor shouldn't promise a quick answer. This path is for vendors that Anthropic has directed to it. A vendor that checks and marks end customers itself follows a different route.